While writing the error handler for a translation workbench, a developer needs to tell a failed pickup of an unfinished turn apart from other failures, and to know whether Claude might quietly begin the translation from the top.

It won't: when the Claude API is unable to resume a Resumable Messages turn (beta, header `resumption-2026-10-08`), it answers with an error and does not restart the turn. These are 400 responses of type `invalid_request_error`, and the handler reads the specific code from `error.details.error_code`. The codes begin with `resumption_`: `resumption_request_changed`, `resumption_token_invalid`, `resumption_token_unusable` and `resumption_token_required`, each with its own fix.

If the workbench uses message threads, the handler needs another branch, since those requests can return a `thread_` code that follows separate thread error fixes.